**Which exception do I catch for an error sent partway through a Claude API stream? I need it for more than one language.**

An error that the API sends after streaming has begun is called an error event, and each SDK delivers all such events as a single type, whatever the underlying cause. In the latest SDK versions the types are:

- Python: `APIStatusError`
- TypeScript: `APIError`
- C#: `AnthropicSseException`
- Java: `SseException`
- PHP: `APIStatusException`
- Go: `*anthropic.Error`
- Rust: `StreamError::Event`

Since the type is the same for every event, it won't tell you what went wrong. After catching it, look at the error's `error.type`, for instance `overloaded_error`, or at its error code if it has one. A dropped connection is a separate case that produces no error event.